**Openings, sequences and rebuttal closings**

A judge or jury is most likely to see a transcript's first pages, and a witness is freshest when questioning begins, so the strongest confrontation should come first. With an adverse witness, the tightest sequences are where the tightest questions belong. If a rebuttal closing follows the deposition, selection has to be stricter again, since what a tribunal retains is the first two minutes and the last two. These points are part of the oral calibration advice in the deposition-prep skill of Anthropic's litigation-legal plugin.